Phase 4 of the Problem Inversion Strategies workflow, in the scientific-problem-selection skill of Anthropic's Bio-Research plugin, is called Evaluate Alternatives. Every alternative generated by inverting the problem is assessed on five criteria: scientific value (how interesting it is), feasibility (how hard it is to execute), timeline (how long it will take), impact compared with the original plan, and whether the researcher still has an advantage.